# The life of a stored Claude monthly recap

A monthly recap is Claude's account of how someone used Claude over a period. It appears on the Reflect page for Free, Pro, Max and Ultra accounts with memory on. Once generated, it passes through these stages.

**Saved.** The recap is stored, and the same version normally shows on each of the person's devices. The date of saving can matter. A recap saved before November 24 doesn't include sessions, such as cloud Claude Code sessions, and stays that way until the person regenerates it with the refresh icon next to the range dropdown.

**Superseded.** A new recap can replace or remove the earlier one that covered the same months.

**Off the page but still kept.** Recaps of earlier months can be found in the person's data export, which is made on the web or Claude Desktop. The export omits recaps that were deleted or that a newer recap for the same months replaced.

**Removed.** Three events end storage: the person deletes the recaps, a chat or session that a recap used is deleted, or the whole account is deleted. The direct route is to open the recap, select "Delete stored reflections" at the very end of the page, and then select "Delete." That step clears all periods on all devices for the account in use, and it is irreversible.

**The exception.** In some cases a recap can stay stored for longer than these events suggest. A recap of a deleted chat, session or task may then show up in the data export until it is removed.